**Direct links to the IP allowlist settings, please. Both products.**

For a Claude Platform organization, use the Security page in the Claude Console:

```
https://platform.claude.com/settings/security
```

For a Claude Enterprise organization, use claude.ai, where the page is **Organization and access** under **Organization settings**:

```
https://claude.ai/admin-settings/organization#ip-allowlist
```

Each page has the **IP allowlist** toggle for this beta feature, which limits covered requests to the IP ranges that you trust. A Claude Enterprise organization has its own list, and only owners and primary owners can change it. In a Claude Platform organization, an admin or owner sets it up.